**Runs stopped after a cleanup**

A news-digest service stopped producing output the day after a colleague archived what looked like an unused environment. The developer keeps running `terraform apply`, and the digests don't return.

The digest agent runs through an `anthropic_beta_deployment`, managed with the Anthropic Terraform provider. Some run failures can't be fixed by retrying, for example when the deployment's environment or vault has been archived or deleted. In that case the API pauses the deployment, and Terraform won't resume it.

Two attributes confirm the diagnosis: the read-only `status` shows `paused`, and `paused_reason` gives the reason. Because `status` is read-only, editing the configuration can't flip it. Recovery goes in order: read `paused_reason`, fix the cause it reports (here, the archived environment), and then unpause the deployment as a separate step.